**Anthropic signs the MCP tunnel artifacts, so Helm or Docker will reject a bad one when pulling, right?**

They won't. Anthropic's release workflow does sign three artifacts for Claude Enterprise MCP tunnels: the Helm chart, the `tunnel-gateway` image (the proxy), and the `tunnel-client` image. Helm, Argo CD and Docker do not check those signatures, so pulling or deploying with them says nothing about whether the signatures are valid. Checking is your job, and it belongs before every install and every upgrade, not only the first one. The tool for it is cosign 3 or later, which checks both the signatures and the provenance.